A bookstore's events coordinator has to write a short message about an author signing. It should sound like the shop's other messages, and the long web address for the event page needs to become something brief and trackable.

Both needs fall under copy generation in the Attentive MCP server, which connects an Attentive account to Claude and other AI assistants. Its Claude marketplace listing says users can draft message copy that follows their brand voice settings or guidance they provide, and can create tracked short links.

She has two ways to steer the tone. The draft can follow the brand voice settings in the shop's account, or she can supply her own guidance, such as asking for a warmer tone for this event. The listed tools include `generate_copy` and `create_short_link`.